**Which attestation states in the Compliance API security posture response mean it no longer counts, and what happens if two reasons apply at once?**

Three known values of `attestation.state` mean the attestation is not in effect:

- `check_passing`: the check passes, which leaves no risk to accept.
- `setting_changed`: the check fails on a different value from the one whose risk was accepted, or the accepted risk was already recorded as ended.
- `review_due`: the attestation's end date has come.

The field holds a single value. If several reasons are true together, the response reports the earliest in the order `check_passing`, `setting_changed`, `review_due`. For instance, an accepted risk that has reached its end date and whose check now fails on another value comes back as `setting_changed`, not `review_due`.